The ListToolsRequest/ListToolsResult exchange comes before the first call to Claude in an application built on the Model Context Protocol (MCP). When a user submits a question, the application server asks the MCP client for a tool list. The client sends a ListToolsRequest to the MCP server and receives a ListToolsResult with all available tools. Only then does the application server make its initial request to Claude, containing the user's question together with that list.